**Q: I typed `/status` in the Code tab of Claude Desktop, hoping to see which managed settings source is active. I got a card with nothing about it. Is the policy missing?**

Not necessarily, because you looked in a place that doesn't display it. In the Claude Desktop Code tab, `/status` opens a card that leaves out the `Setting sources` line, and that line is the one that shows the managed source Claude Code selected. Open a terminal on the developer's machine, start the Claude Code CLI, run `/status` there, and read `Setting sources`. For a `managed-settings.json` file that applies, it looks like this:

```text
Setting sources: Enterprise managed settings (file)
```